`user.tool_confirmation`, the allow-or-deny event of Claude Managed Agents (beta, Claude API), should be sent as soon as the tool-use event that needs it arrives. Such an event is an `agent.tool_use`, `agent.mcp_tool_use` or `agent.custom_tool_use` whose `evaluated_permission` is `ask`. The same id can also be listed in the `stop_reason.event_ids` field of a `session.status_idle` event, but that idle event can come much later, or it may never come.